**Which errors can the service account removal endpoint return?**

*I'm building error handling around removing service accounts from workspaces in the Claude API. Is there an endpoint-specific error code, and where does it show up?*

The Delete Service Account Workspace Member endpoint (`DELETE /v1/organizations/workspaces/{workspace_id}/service_accounts/{service_account_id}`) can return `sandbox_egress_restricted` with HTTP status 403. You read that code from `error.details.error_code` in the response body.

Beyond that, the endpoint can return the general HTTP errors that apply to any Claude API method, and it returns 400 when the workspace is archived. A membership that was already removed is not an error case, because removal is idempotent and returns 200.